Reading through a long message thread, a newly hired accountant hits a name and an abbreviation that he does not recognize, so he asks Claude about each. Questions in the form "who is X" or "what does X mean" have a set procedure in the memory-management skill of Anthropic's productivity plugin. Claude is told to check `CLAUDE.md` first, because that short working-memory file holds the most frequent contacts and the most common terms. It then checks the `memory/` directory, the full knowledge base, for complete detail. When neither place has an entry, the skill gives Claude the words to use: "I don't know what X means yet. Can you tell me?" The accountant can then supply the meaning once he finds it out.